Farah, a junior designer at an insurance startup, compares the built page with her design and finds gaps she never chose. Her notes said `16px` in some places and nothing at all in others, so the developer filled in the blanks.

The first two principles of the `design-handoff` skill address both problems. The skill, in the design plugin of Anthropic's GitHub repository anthropics/knowledge-work-plugins, guides Claude in writing developer handoff specs.

The first principle is "Don't assume". Its reasoning reads: "If it's not specified, the developer will guess. Specify everything."

The second is "Use tokens, not values". A design token is a named reference for a color, type style or spacing, and the skill's example is to reference `spacing-md` rather than `16px`. Under these principles, Farah's spec would leave no blanks and would name tokens for spacing.